**Something feels off with our repo. I've been using SpecSheriff for a while, and lately I have a hunch its tools have stopped checking anything. Is there a way to diagnose that?**

That suspicion is one of the cases the `spec-doctor` skill is meant for. In the SpecSheriff plugin, a spec-anchored development plugin from the Claude marketplace, `spec-doctor` does two things: it checks a repository's setup for SpecSheriff, and it goes over the repository's instruction files for agents together with the user. The listing names a user's suspicion that the SpecSheriff tools no longer check the repository as one reason to use it, so `spec-doctor` is the skill to reach for in your situation.